# Timeline: OBF Token Enforcement in the Zoom Meeting SDK for Web

The Zoom plugin, a partner-built Claude plugin in Anthropic's knowledge-work-plugins repository, includes an error-code reference for the Zoom Meeting SDK for Web. It gives two 2026 enforcement dates for OBF tokens. Two tokens are involved: the OBF token, also called an App Privilege Token, which is generated via the Zoom API, and the ZAK token, which belongs to a Zoom user.

**February 7, 2026.** From this date, an OBF token must be valid if one is provided. It cannot be expired or malformed.

**March 2, 2026.** From this date, an app cannot join external meetings without a valid OBF or ZAK token.

Two error codes relate to these tokens, and both responses carry `meetingStatus` 3. Error 4012 rejects an anonymous join:

```json
{
  "meetingStatus": 3,
  "errorCode": 4012,
  "errorMessage": "Anonymous joins are not allowed for this SDK app. Authenticate the Zoom user and provide a ZAK or OBF token."
}
```

To resolve 4012, generate an OBF token via the Zoom API or get the user's ZAK token via `/users/me/zak`. Then pass the token in the `obfToken` or `zak` join parameter.

Error 4013 reports a token that is absent or invalid:

```json
{
  "meetingStatus": 3,
  "errorCode": 4013,
  "errorMessage": "The OBF or ZAK token is not provided or invalid. Make sure it's not expired or malformed."
}
```

The reference lists three steps for 4013. Check the token's expiration, since OBF tokens expire. Verify that the token format is correct. Regenerate the token if it has expired.